**Flag and pass samples for Claude content moderation**

Flag and pass samples are the two sets of content a team writes before developing a content moderation solution with Claude. One set holds items that should be flagged, and the other holds items that should be left alone. Both sets should deliberately contain edge cases and hard scenarios that a moderation system might handle poorly. After the samples exist, the team reviews them and derives a well-defined list of moderation categories from what it finds.